**An agent in one session keeps pulling from a low-quality site. Can I block that domain right now, and will other sessions be affected?**

You can block it for that session alone. In Claude Managed Agents, web search and web fetch have per-tool settings, `allowed_domains` and `blocked_domains`, that `sessions.update()` can change on an existing session. Get the session to `idle` (interrupt it if it is running), put the domain in `blocked_domains`, and send the whole `agent.tools` array.

The new lists govern the remainder of that session. They don't propagate to the agent object, so other sessions are unaffected. Because the array is a full replacement, keep the toolset's `default_config` and `configs` and each custom tool's `permission_policy`. Otherwise the policy reverts to `always_allow` and disabled web tools come back on.